**Q: What has to be in the chart before Claude lists a ####F code with the anthropics/healthcare procedure-coding skill?**

The note has to show that the measure was deliberately captured for reporting. The procedure-coding skill, which turns encounter documentation into claim-ready procedure codes, names three kinds of evidence for a CPT Category II tracking code (four digits followed by F):

- a quality-measure or health-maintenance section in the note
- attestation language specific to the measure
- a structured screening result

The skill tells Claude to output a Category II code only when the note shows that deliberate capture. Tobacco status mentioned in a routine social history, with none of those signs, would not qualify.